Amara distributes a plugin with a formatting check to everyone at her nonprofit. Grant writers see it fire in their chats and tasks, but the lone web developer says it never runs while he codes.

In Claude Desktop on 3P (third-party), the check is a hook, which runs at a set point in a session, and a plugin's source decides where its hooks run. Amara placed hers in the `org-plugins/` directory, and plugins from there run hooks in tasks and chats but not in Code sessions. Plugins from the administrator's marketplaces run hooks in tasks, chats, and Code sessions, and so do plugins uploaded by the user.

To reach the developer, Amara delivers the plugin from one of her marketplaces. Marketplace hooks in Code sessions require Claude Desktop 1.32352.0 or later, and hooks in chats require 1.52386.0 or later.